When a platform doesn't serve a given resource, a developer using a Claude SDK finds out in one of two forms: the resource is missing from the client's type, or using it produces an error stating that it isn't served. These are the two outcomes that the Claude SDKs' shared rules give for a platform client, as recorded in the contributor file CLAUDE.md of the anthropic-sdk-typescript repository.